**Why Claude changed a kill command with no terminal warning**

If Claude rewrites a process-killing command during a Claude Code session on Linux and no banner explains why, look at the Bash tool result. Claude Code puts its refusal there when the pattern would match the Claude Code process, and in most cases Claude corrects the command on its own. The refusal names the process ID and starts with these words:

```text
pkill: refusing to run — this pattern matches the Claude CLI process (PID 12345)
```